**Code execution containers as used by programmatic tool calling**

Code execution containers are the only containers that programmatic tool calling uses, because the feature has no separate type. On the Claude API, this feature lets Claude's Python code call your tools from a sandbox, and it requires `code_execution_20260120` or later. Each container expires 30 days after it is created. About 5 minutes of inactivity causes it to be checkpointed, and a request carrying its ID restores it as long as the 30-day window is still open.